**I set `drop_block` on the one request where I removed the advisor on Claude Mythos 5.2. Can the following requests go back to normal?**

They can't. After you remove or edit the Claude API advisor tool (beta `advisor-tool-2026-03-01`) mid-conversation, `thinking.block_binding.prefix_mismatch_behavior` has to be `"drop_block"` on the request with the edit and on every request after it. The edit invalidates the thinking blocks already in the history, and this setting is what avoids the 400 from the history-editing check, which Claude Mythos 5.2 enforces on every account.

The setting belongs to the beta `thinking-binding-controls-2026-08-01`. This fragment shows only that field:

```json
{"thinking": {"block_binding": {"prefix_mismatch_behavior": "drop_block"}}}
```

Keep sending the advisor beta header too, so that the old `advisor_tool_result` blocks are accepted.